**File downloads are flaky in my Zoom Virtual Agent chat on iOS. Any OS version requirement?**

Yes. File download inconsistency is one of the common issues listed in the virtual-agent iOS troubleshooting guide of the partner-built Zoom plugin, which lives in Anthropic's knowledge-work-plugins repository. According to that guide, download behavior via WKWebView, the iOS web view component, requires iOS 14.5+ support paths. When downloads behave inconsistently, check which iOS version the affected devices run and whether the app's WKWebView download handling uses the support paths for iOS 14.5 and later.